No thinking budget and no way to disable thinking: with both unavailable on Claude Sonnet 5.6, a Messages API request has one parameter left for controlling the amount of thinking. That parameter is effort, set through `output_config.effort`. A developer who wants as little thinking as possible passes `output_config={"effort": "low"}` in the Python SDK. Claude Sonnet 5.6 then does less thinking and may skip it when a request is simpler, though it does less checking of its own work at that level.